**Rebuilding my index from the same prompt moves the score more than any edit plausibly would. More reps?**

More reps over one build won't help, because they only rescore the same fixed index and never sample the randomness of building it. When you are hill-climbing a Claude-powered app (editing it and re-running a fixed eval each round) and the spread between no-change builds exceeds a plausible one-edit effect, you have two remedies. One is to build K times per variant and compare build-pooled means, so that each variant's number averages over several builds. The other is to move the lever closer to the score, meaning that you tune something with less random generation standing between your edit and the measured result.